**`RBACRoleSource` (Claude API)**

`RBACRoleSource` is a type defined in the Claude API's RBAC Roles reference, under the heading RBAC Role Source. A value of this type is one of two variants, and the reference writes the definition as:

```
RBACRoleSource = RBACRoleSourceBuiltIn or RBACRoleSourceCustom
```

The first variant listed is `RBACRoleSourceBuiltIn`, and the second is `RBACRoleSourceCustom`.